A game studio's tools engineer is designing a bug-investigation assistant in Go. He assumed he needed two agents, one with the platform's standard tools and one that talks to GitHub, plus relay code passing messages between them.

One agent can hold both. In Claude Managed Agents (accessed via `client.Beta` in the Go SDK), the `Tools` list accepts the built-in agent toolset and an MCP toolset side by side. The agent toolset is the platform's own set of tools, which includes web fetch and web search. An MCP toolset exposes the tools of an MCP server, an external tool service declared in `MCPServers`.

```go
Tools: []anthropic.BetaAgentNewParamsToolUnion{
    {OfAgentToolset20260401: &anthropic.BetaManagedAgentsAgentToolset20260401Params{}},
    {OfMCPToolset: &anthropic.BetaManagedAgentsMCPToolsetParams{
        MCPServerName: "github",
    }},
},
```

Each toolset gets its own list entry: `OfAgentToolset20260401` for the built-in one, `OfMCPToolset` for the server. This list goes in `anthropic.BetaAgentNewParams`, together with an `MCPServers` entry named `"github"`.